Structured outputs and the Opus family overlap in seven models. With this stable Claude Platform feature, a request includes a JSON schema and the response follows it. The Opus IDs that support it are:

1. `claude-opus-4-5-20251101`
2. `claude-opus-4-6`
3. `claude-opus-4-7`
4. `claude-opus-4-8`
5. `claude-opus-5`
6. `claude-opus-5-5`
7. `claude-opus-5-6`

Only the first of the seven has a date in its ID.